**Honest beginner question: why does Linked billing make my server call auth.claude.com before the redirect? It feels like an extra hop.**

That call is the pushed authorization request, `POST https://auth.claude.com/v1/oauth/par`, and its job is to pass the approval's details from your back end instead of through the browser. Linked billing, which is part of the Claude Platform OAuth beta, takes values such as the scope, the user profile ID, the redirect URI, and the `state` in that server-side request.

In return you get a `request_uri`. The URL that the browser follows then needs just two parameters, as this Python shows, where `response` is the reply to the pushed request:

```python
from urllib.parse import urlencode

query = {"client_id": CLIENT_ID, "request_uri": response.json()["request_uri"]}
approval_url = f"https://auth.claude.com/oauth/authorize?{urlencode(query)}"
```